**Cowork's prompt for renamed or moved folders**

A Cowork prompt added in Claude Desktop v6.6395.0 (2026-11-17) deals with folders connected to a cloud session. When such a folder is renamed or moved, the prompt offers to keep it connected. The person then doesn't have to connect the folder again. The release added this prompt on macOS.